Thirty minutes are set aside, before an earnings update goes out, to check its content, formatting, accuracy and timeliness. That check follows a 2-3 hour stretch in which the report itself is built as a DOCX file of 8-12 pages with a specific structure. These steps are Phase 5 (Quality Check & Delivery) and Phase 4 (Report Creation), the end of the five-phase workflow in earnings-analysis, a skill from the earnings-reviewer agent plugin in anthropics/financial-services.